**`BetaAnalyticsSessionProjectActivity`**

`BetaAnalyticsSessionProjectActivity`, in the Claude API's beta Analytics API, holds per-project activity data for a given day, specifically for projects in the new projects experience. Two string types share its `SessionProject` naming. `BetaAnalyticsSessionProjectGroupBy` is a dimension to group project activity by, and `BetaAnalyticsSessionProjectStatus` has one value for active and one for archived.

```
BetaAnalyticsSessionProjectGroupBy = "rbac_group_id" or "user_id"
BetaAnalyticsSessionProjectStatus = "active" or "archived"
```